Watching Argo CD, a developer at a bike-share operator notices that a preparation task runs every time she fully syncs the connector between Claude and the fleet-tracking tool. She had expected it once. She also wants to know where its certificates ended up.

This is normal for the Claude Enterprise MCP tunnel stack. On Argo CD, every full sync runs the stack's setup component, with two exceptions: the chart value `setup.skip` is `true`, or the install uses its own server certificate.

The setup component stores the certificates in a Secret that has the same name as the Argo CD Application. If her Application is called `mcp-tunnel`, that is the Secret's name. What later syncs require depends on who creates the certificates: a setup token or her own certificate authority.